**What does "unified Claude" mean in the Claude Desktop app? Is it a separate product?**

It is a way of working inside Claude Desktop. Unified Claude combines chat and Claude Cowork, so there is one message box, and you type into it without first picking whether you want chat or Cowork. The choice between the two modes no longer comes before the message. Anthropic's Claude changelog describes unified Claude as generally available and on by default in current versions of Claude Desktop for organizations that use Amazon Bedrock, Google Cloud, or Microsoft Foundry.